**How many different API calls might one user turn need when managing Claude message threads by hand in Python, and in what order?**

Up to three. With message threads (beta `message-threads-2026-08-12` on the Messages API), a hand-written send function starts the turn with `reply = None` and works down this list:

1. **Continue**, carrying only the new messages. It runs when threading is on and you hold a previous response `id`.
2. **Create**, carrying the full conversation in a new thread. It covers the first turn and a replay, while threading is still on.
3. **Plain request** without `thread`, also carrying the full conversation.

The guards for the three steps are `if threaded and previous_id is not None`, `if reply is None and threaded`, and `if reply is None`. A later form runs only when no reply exists yet, so a successful continue ends the turn after one call.